**Q: I need a fresh token for Zoom Meeting SDK authentication and I have Node.js handy. What does the token need to contain?**

The Zoom plugin's Windows Meeting SDK troubleshooting checklist, in Anthropic's knowledge-work-plugins repository, regenerates the JWT with `jwt.sign()` from the `jsonwebtoken` package:

```javascript
const jwt = require('jsonwebtoken');
const token = jwt.sign(
  {
    appKey: 'YOUR_SDK_KEY',
    iat: Math.floor(Date.now() / 1000),
    exp: Math.floor(Date.now() / 1000) + 7200,  // 2 hours
    tokenExp: Math.floor(Date.now() / 1000) + 7200
  },
  'YOUR_SDK_SECRET'
);
```

The payload has four fields. `appKey` holds your SDK key and `iat` is the current Unix time in seconds. Both `exp` and `tokenExp` are the current time plus 7200 seconds, which is 2 hours. The second argument, your SDK secret, signs the token.